**Automatic move of local projects in Claude Desktop**

Claude Desktop automatically moves Claude Cowork projects that you created from a folder on your computer into your Claude account. Each project keeps its name. The move happens on Pro, Max, and Ultra plans; on Team and Enterprise plans, it happens once Chat and Cowork unified is on for you. Afterward, the original local project no longer appears in your projects list.